`api-version` differs between the two Azure managed identity endpoints that provide Microsoft Entra tokens for Claude API federation, and so does the required header.

| Endpoint | Header | `api-version` |
| --- | --- | --- |
| IMDS (VMs, VM Scale Sets): `http://169.254.169.254/metadata/identity/oauth2/token` | `Metadata: true` | `2018-02-01` |
| URL in `IDENTITY_ENDPOINT` (App Service, Functions, Container Apps) | `X-IDENTITY-HEADER`, set to the `IDENTITY_HEADER` environment variable | `2019-08-01` |

When the resource has several user-assigned identities, add `client_id=<IDENTITY_CLIENT_ID>` to choose one.